Travelers using a trip-planning assistant complain that it feels slow. Its developer built it on the Messages API, and the logs show why: when someone asks about a weekend in Lisbon, the app fetches the weather, waits, then fetches hotel prices, waits again, and only then looks up train times.

None of these three lookups needs the result of another, which makes them independent tool calls. The fix that suits this problem is to run independent tool calls in parallel, meaning at the same time rather than one after another. That shortens the wait for the person using the agent.

The condition matters. Parallel execution is for calls that are independent of each other, so the developer should first sort out which calls stand alone and run those together.